**Finding how an Anthropic vault credential authenticates**

The authentication configuration of a credential in an Anthropic vault is split over three nested attributes when read through Terraform. One is `static_bearer`, another is `mcp_oauth`, and the third is `environment_variable`. None of them can be set from the lookup, because they are read-only. All three sit under the `auth` attribute of the `anthropic_beta_vault_credential` data source in the Anthropic Terraform provider, which is in public beta.

```
auth.static_bearer
auth.mcp_oauth
auth.environment_variable
```